A legal writing instructor who helps at a housing clinic fears that students will hand in any draft that looks polished. The second practice exercise in the `ramp` onboarding skill, from the legal-clinic plugin in Anthropic's claude-for-legal repository, targets that habit. Using the intake from the fake client interviewed in the previous exercise, the student runs:

```
/draft eviction-answer
```

This returns a first draft. The student reads it and answers three questions: what is right about it, what is wrong, and what they would change before showing it to the professor.

The skill states the purpose directly: "the draft is competent but not final." The exercise teaches the student to read critically rather than accept what the tool produces, and it happens while the client is still made up.